One approval of a tool call in a remote session can cover more than that single call. It might extend to later uses of the tool within the session (`session`), to later calls for a particular website (`site`), to the user's other sessions as well (`always`), or beyond the call in another way (`other`). An approval limited to the one call is `once`. In Anthropic's Compliance API remote session messages, a `permission_response` Control block reports this reach in `scope`, which is null for denials and unknown cases.